**Q: Our ingestion pipeline prepends the title and chapter name to every passage before embedding, and I'm tired of maintaining it. Is there a model that makes this unnecessary?**

Look at Voyage AI's contextualized chunk embedding models. They produce one vector per chunk (a piece of a longer document), and those vectors capture the full document context without manual metadata augmentation like your prepending step.

`voyage-context-4` is optimized for general-purpose and multilingual retrieval quality, and `voyage-context-3` is its previous generation. Call either with `contextualized_embed()` instead of `embed()`. Both default to 1024 dimensions and also offer 256, 512 and 2048.

Mind the input limit: their 120,000-token context applies when `enable_auto_chunking` is `true`. Otherwise all inputs together can't exceed 32,000 tokens.